**Code review: a demo script for Claude Managed Agents memory**

The script below uses the Anthropic Python SDK and memory stores, the public-beta feature that gives an agent persistent files under `/mnt/memory/`. The `agent`, `environment` and customer `store` are created earlier.

```python
session = client.beta.sessions.create(
    agent={"type": "agent", "id": agent.id, "version": agent.version},
    environment_id=environment.id,
    resources=[{
        "type": "memory_store",
        "memory_store_id": store.id,
        "access": "read_only",
        "instructions": "This customer's personal preferences.",
    }],
)
# ... conversation ...
client.beta.memory_stores.delete(store.id)
seeded = client.beta.memory_stores.memories.create(
    store.id,
    path="/purchase-history.md",
    content="## Recent purchases\n- Canvas tote, olive, $89 (Jan 2026)\n",
)
```

**Access level.** The entry has the right shape, but `access` takes `"read_write"` or `"read_only"`, and this agent is meant to save the preferences it learns. Change it to `"read_write"`.

**Seeding position.** The `memories.create` arguments are correct, and `seeded.path` reports the file written. The placement is wrong twice over. The call must come before the store is deleted, and seeding known data such as purchase history or profile details belongs ahead of all session creation, so that the agent begins with those facts. Move it to the top.

**Teardown.** Deleting the store is only one part of cleanup. The Claude Cookbook memory guide of April 24, 2026 waited for idle sessions first, using a `wait_for_idle_status` helper imported from its own `utilities` module, and then ran this sequence:

```python
wait_for_idle_status(client, session.id)
client.beta.sessions.archive(session.id)
client.beta.memory_stores.delete(store.id)
client.beta.agents.archive(agent.id)
client.beta.environments.archive(environment.id)
```

Note the two verbs: the session, agent and environment are archived, whereas a memory store is deleted. A shared catalog store, if one is added later, needs its own `delete` call.